**My Claude Code status line script works most of the time, then misbehaves in a brand-new session. Is checking for null enough, or am I missing something?**

There are two separate cases to cover. Claude Code leaves some fields out of the status line JSON altogether, such as `prompt_id` before the first user input or `vim` when vim mode is off. Other fields are present with a `null` value: `context_window.used_percentage` and `context_window.remaining_percentage` can be `null` early in the session, and `context_window.current_usage` can be `null` too.

Use conditional access for keys that may be missing, and fallback defaults for values that may be `null`:

```bash
input=$(cat)
mode=$(echo "$input" | jq -r '.vim.mode // empty')
pct=$(echo "$input" | jq -r '.context_window.used_percentage // 0')
```